By default, the effective spend limit report for a Claude Enterprise organization covers every period for which a member resolves a limit, with one row each. An administrator who cares only about weekly caps can cut the report down to that period. On the beta Claude API endpoint `GET /v1/organizations/spend_limits/effective` (Claude Enterprise only), the filter is the optional `period[]` query parameter, an array of up to 3 values drawn from `"daily"`, `"monthly"` and `"weekly"`.